Two situations can lock a person out of an app whose only entrance is a Claude button. In one, the person deleted their Claude account, an event that Anthropic does not report to the app. In the other, the person belongs to a Claude Enterprise organization and is among those who can't sign in with Claude, despite having registered with it earlier. A second login method on every account covers both cases for Sign in with Claude (beta). How to treat an account after a Claude deletion is left to the developer.